**Is there a way to let Claude search my company's internal knowledge in Guru?**

Yes. Guru has a listing in the Claude marketplace at claude.com/marketplace/plugins/guru, described with the line "Search and interact with your company knowledge." The listing page has an "Add to Claude" link for adding the integration. The connection runs through Guru's MCP Server, the component that links Anthropic's Claude to a company's knowledge. As the word "interact" suggests, search is only part of it: alongside tools such as `search_documents`, the listing names `create_draft` and `update_card`.